Hannah directs a small food bank and has to produce an annual report for donors. She knows what the finished report should cover, but she has no time to break the job into pieces, track each one, and stitch the results together.

An entry in the Claude changelog describes a feature built around that division of labor: "Describe what needs to get done and Claude manages the work: it scopes, runs parallel threads, reviews, and assembles." The user's part is the description. Hannah would state what the donor report needs to be.

Claude's part has four activities. It scopes the work, it runs parallel threads so that pieces proceed alongside one another, it reviews, and it assembles. In Hannah's case, the dividing, checking, and combining that she lacked time for are what the changelog says Claude manages.